Reading encrypted data stored at Anthropic requires a data key, and that data key may itself be locked under a key belonging to the customer. In that arrangement Anthropic calls the customer's key management service (KMS) to have data keys wrapped (encrypted) or unwrapped as it writes and reads. The customer's key does not encrypt the stored content directly; it protects the data keys that do. This layered design is known as envelope encryption, and Anthropic's feature built on it is customer-managed encryption keys, abbreviated CMEK.